# Decision guide: where user content goes in prompts under EFS on Amazon Bedrock

Prompt layout matters to platforms that offer Enterprise Frontier Safeguards (EFS) on Amazon Bedrock, because retained transcripts land in an S3 bucket and the bucket's holder reviews Safety Cases from what arrives there. The bucket and KMS key are settled before each end customer's onboarding begins, and onboarding runs separately per customer, so the answer can differ between customers.

**If the end customer holds the bucket and key.** Their transcripts omit your system prompt and tool definitions. Suppose your product pastes a user's draft document into the system prompt. The customer's reviewers would never see that draft. Keep their users' content out of the system prompt.

In this arrangement the customer grants your AWS role a small set of permissions, so that you can save the bucket on their Bedrock project:

- `s3:GetObject` and `s3:PutObject`, limited to `amazon-bedrock-retention-storage-validation/*`
- `kms:GenerateDataKey` and `kms:Decrypt` on the key

**If your platform holds the bucket and key.** You are the reviewer, and the choice of AWS account affects what you get. Create the bucket in the account that makes the requests. A bucket in any other account can receive transcripts missing your system prompt and tool definitions.

| Holder | Bucket location | System prompt and tool definitions |
| --- | --- | --- |
| End customer | Their bucket | Left out |
| Platform | Requesting account | The account to use |
| Platform | Another account | Can be left out |

Some customers need extra reading before onboarding: those who already have a user profile, buy API access from you, or serve Claude to customers of their own. Anthropic gives separate guidance for them.